**Comparison: where the savings came from in Anthropic's Claude Platform tests**

Anthropic's article "Reducing cost and improving performance with Claude Platform" (Lance Martin, September 8, 2026, later updated for Opus 5.5) reported savings from a plain model switch and from three Claude Code commands in the claude-api skill.

| Test | Change | Cost | Quality |
|---|---|---|---|
| Customer support, six prompts with one planted anti-pattern each | Opus 4.8 to Opus 5.5, model ID only | around 18% lower | not reported here |
| Same prompts on Opus 5.5 | `/claude-api prompt-audit` | an additional 9% lower | up around 2 percentage points |
| LegalBench, Opus 5.5 baseline | `/claude-api cost-optimize` | ~67% lower | moved less than a point |
| tau2-bench retail, Opus 5.5 baseline | `/claude-api cost-optimize` | ~73% lower | pass rate unchanged |
| Customer support, Opus 4.8 at default (high) effort | `/claude-api hillclimb` | about one fifth of the original | 90.5% vs 78.6% on 14 held-out tickets |

The causes differed. The 18% came from pricing, as Opus 5.5's input tokens and prompt cache reads are cheaper than Opus 4.8's. The audit's 9% came from eliminating extra tool calls and duplicated reasoning. LegalBench combined partial prompt caching, low effort and the Batch API, with thinking tokens down ~84%, while tau2-bench retail relied on caching ~93% of the prompt.

The hillclimb result came in stages. Opus 5 at low effort with prompt-audit reached 98.9% train accuracy at 2.6 cents per ticket. Sonnet 5 at low effort cost 1 cent but scored 88.9%, until added routing rules and a refund-cap cross-reference lifted it to 98.9% at the same cost.